Checking #project-feedback every hour, continuing until each bug report found in that run has been triaged, actioned and answered, and exploring three solutions per bug in parallel worktrees under adversarial review can all be requested in one Claude Code prompt. The Claude Code team gives this prompt as its illustration of a proactive loop:

```
/schedule every hour: check #project-feedback for bug reports. /goal: don't stop until every report found this run is triaged, actioned, and responded to. When fixing a bug, use a workflow to explore three solutions in parallel worktrees and have a judge adversarially review them.
```